**Once an AI agent is live, how much work is really left?**

Most of it, according to the Cresta team, which built the agent builder Conductor on the Claude Agent SDK. The team's view is that getting to production is the easy part. By its estimate, the initial build accounts for only about 20% of the effort. The other 80% goes to the testing, optimization and continuous improvement that follow. Cresta's practical recommendation follows from that split: design your tooling around the iteration loop rather than the launch.